`CLAUDE_CODE_DISABLE_MOUSE_CLICKS` is an environment variable that Claude Code added in version 2.1.195 (June 26, 2026). It turns off three kinds of mouse input in fullscreen mode: click, drag and hover. Scrolling with the mouse wheel is kept. The variable arrived three days after version 2.1.187 (June 23, 2026), which had made select menus in fullscreen mode clickable, among them permission prompts, `/model` and `/config`.